When planning a move to Claude Fable 5.2 or Claude Mythos 5.2, two features get opposite answers. Messages API requests to either model can use fast mode, subject to platform availability that is listed model by model and should be checked first. An application that relies on Priority Tier, however, won't find either of these two models supported there.